**Choosing a Claude Code model for work too big for one sitting**

Work that runs longer than a single sitting is what the most capable models in Claude Code, the Claude Fable models such as Fable 5.2, are suited to. You won't get one as an account-type default, since that holds for every plan and provider; choose it yourself, for example with `/model fable`. To keep it pushing toward a specific outcome, set a goal for the session.